A beekeeping supply shop's Q&A assistant uses the Claude API, and its developer distrusts the latest test results without being able to say which part feels wrong. He wants a way to divide the doubt into pieces that can be examined.

Anthropic's eval health checklist sorts its checks into five groups, each asking one question:

- **Task design:** are the cases right?
- **Harness design:** is the scaffolding right?
- **Metrics hygiene:** are cost and latency measured correctly?
- **Grader design:** is the scoring right?
- **Can it detect the change you're after:** is there enough signal for the decision?

He maps his worries accordingly. A vague question about hive placement belongs to task design. A suspicious response-time figure belongs to metrics hygiene. Doubt that the eval could separate two similar prompts belongs to the fifth group. Each check is answered from the actual code, config and data.